**Q: I've always thought SSO was something you only get with pricier seats. Can we hook up single sign-on if everyone's on Standard seats in Claude Team?**

Yes. Single Sign-On (SSO) is part of the Claude Team plan, and Standard seats include it. The plan's identity and access management also covers Domain Capture, which together with SSO strengthens authentication security and improves the user experience; Just-in-Time (JIT) provisioning, which streamlines authentication and helps manage access across the organization; and role-based permissioning, which lets you set access levels and control user privileges. On top of that, the Team plan provides admin tools and billing management so that access and billing are handled in one central place.